`rate_limit` and `workspace_rate_limit` are the `type` values that the Claude Rate Limits API puts on organization entries and workspace entries, respectively. The identifying fields differ between them: a `rate_limit` entry has `id`, while a `workspace_rate_limit` entry has `workspace_id` and `rate_limit_id`. The rest of the entry layout is common to both, namely `group`, `models` and `limits`. Either kind arrives in a response made of a `data` array and a `next_page` field.